# How to see and change the active matter in the corporate-legal plugin

The `matter-workspace` skill in the corporate-legal plugin of Anthropic's claude-for-legal repository keeps each client matter in its own folder, named by a slug (a lowercase, hyphenated identifier such as `zenith-renewal`). The `Active matter:` line in the practice-level CLAUDE.md records which matter is current. Four subcommands show or change that state.

**See every matter.** Run `/corporate-legal:matter-workspace list`. Claude enumerates `matters/*/matter.md`, takes the status from each file's front-matter or first few lines, and prints a table with these columns:

| Slug | Client | Matter type | Status | Opened | Active |
|---|---|---|---|---|---|

A `*` marks the currently active matter. If `_archived/*` holds any matters, they appear under a separate "Archived" heading.

**Move to a matter.** Run `/corporate-legal:matter-workspace switch <slug>`. The skill tells Claude to check that `matters/<slug>/matter.md` exists and, if it is missing, to offer `/corporate-legal:matter-workspace new <slug>`. Otherwise Claude edits the line to `Active matter: <slug>` and shows the `matter.md` summary so you can confirm that you are on the right matter.

**Finish a matter.** Run `/corporate-legal:matter-workspace close <slug>`. After confirming that `matters/<slug>/` exists, Claude appends a "Closed" entry with today's date to the matter's `history.md` and moves the folder to `matters/_archived/<slug>/`. When the closed matter was the active one, the line becomes `none — practice-level context only`.

**Work outside any matter.** Run `/corporate-legal:matter-workspace none`. This sets `Active matter:` to `none — practice-level context only`, and Claude confirms the change with you.